**Google-managed Claude and uploaded file IDs**

*Hi all! We're porting a service from the Claude API to Claude Models on Google Cloud, the Google managed one. Today our images are a mix of links and uploaded file IDs. Can those stay as they are?*

They can't. On Claude Models on Google Cloud (Google managed), Claude vision is stable but takes only base64 image sources. Sources of type `url` (a link to a hosted image) and type `file` (a `file_id` from the Files API) are unavailable, so each image must be encoded and embedded in the request:

```python
{
    "type": "image",
    "source": {"type": "base64", "media_type": "image/png", "data": image_data},
}
```

Review your payload sizes during the port as well. The request size limit on the Google-managed platform is lower than the Claude API's, and base64 places the image data inside the request body.